A Claude Enterprise smart report, which breaks down what spend is producing, has several sections that matter for consumption management. Cost per session by type of output shows which kinds of work are expensive to produce. Most common frictions and Inefficiencies cover rework loops and sessions with no usable output, and repeated friction often points to a connector or setting to turn on. Recommendations lists recurring workflows to package as shared skills, whose cost and ROI can later be tracked in the Skills view of Analytics. Most expensive sessions shows where spend concentrates.